**`CLAUDE_CODE_SESSION_ID` in stdio MCP servers**

`CLAUDE_CODE_SESSION_ID`, the session ID variable that Claude Code sets automatically, behaves differently in a stdio MCP server subprocess than in Bash or hooks. The server retains the ID it was spawned with. When you start Claude Code with `--resume <session-id>`, the server receives the resumed ID, the same one that hooks and Bash see. With `--continue`, or with `--resume` and no explicit ID, the server may receive the initial startup ID instead.